An organization on Claude Platform on AWS that brings its own AWS KMS key to a Workspace needs a single-Region key located in the Workspace's Region. Where the key lives in a different AWS account from the Workspace, the only way to attach it is an update to a Workspace that is active. The key is identified by its ARN, which is the value that the Workspace's `external_key_id` field takes on this platform.